# Exercise: repair this `multiagent` argument

The snippet below belongs to an `anthropic_beta_agent` resource in the Anthropic Terraform provider, which manages an agent in Claude Managed Agents through a beta API. The author wants the agent to delegate to a researcher and to let workflows use an editor. The author also wants the advisor model, which was on earlier, turned off, and so deleted its line. Find three faults.

```hcl
# Incorrect
multiagent = {
  subagents = { enabled = { predefined_agents = [
    { agent = { id = anthropic_beta_agent.researcher.id } }
  ] } }
  workflows = { predefined_agents = [
    { agent = { id = anthropic_beta_agent.editor.id } }
  ] }
}
```

## Answers

1. **The dated type name is missing.** `multiagent` holds exactly one key, `multiagent_20261001`, and the settings belong underneath it.
2. **`workflows` lacks its `enabled` level.** It is shaped just like `subagents`. The two lists differ only in purpose: `subagents.enabled.predefined_agents` gives the agents available for delegation, and `workflows.enabled.predefined_agents` gives the agents that a workflow can use.
3. **Deleting `advisor` turned nothing off.** An agent retains its existing value for any of `subagents`, `workflows` or `advisor` that is dropped from the configuration. Only `disabled = {}` inside the setting switches it off.

```hcl
# Corrected
multiagent = {
  multiagent_20261001 = {
    subagents = { enabled = { predefined_agents = [
      { agent = { id = anthropic_beta_agent.researcher.id } }
    ] } }
    workflows = { enabled = { predefined_agents = [
      { agent = { id = anthropic_beta_agent.editor.id } }
    ] } }
    advisor = { disabled = {} }
  }
}
```

Both entries give only an `id`, so each receives its agent's latest version when first applied. An entry like this stays on that version when its agent gets a new one, unless the entry's position in the list changes.